**Why does one message in the Events tab have a Deltas view while others from the same session don't?**

The **Deltas** view exists for a message that streamed while you had the page open, and it shows that message's event deltas. A message that lacks it most likely didn't stream during that time. The **Events** tab belongs to the Inspector, the side panel of the Claude Console session viewer for Claude Managed Agents (beta). It lists every raw event on the current thread in the order the server sent it, and selecting any event displays its JSON. To study a message's deltas, keep the session open while it streams. The viewer is restricted to Developers and Admins.